**Q: How do I avoid solving the wrong version of a competition problem?**

Write down 2–3 readings of the problem statement before you start solving, and flag whichever one makes the problem trivial. That is Pattern 60 in the math-olympiad plugin's verifier_patterns.md, called the "Easiest-interpretation trap". The trap is solving the easiest grammatically valid reading of a statement instead of the intended one.

The pattern warns that olympiad problems often plant an easy misreading, which is why the trivial reading gets flagged rather than accepted. Its instruction is to solve the hard reading and to note the easy one only as a remark.